**Total beginner here! I just found the Metricool Social Media Management plugin for Claude and have no idea where to start. Is there something in it that walks me through setup?**

There is: the `metricool-get-started` skill, whose purpose is to set up Metricool and get you to a first result. It checks the connection and shows which brands and networks are connected. If a network needs to be connected or reconnected, it does that. When a request could refer to more than one brand, it resolves which brand you mean. It also schedules a first post. Like the plugin's other skills, it works through the Metricool connector and your Metricool sign-in.